**Name of the Claude API field that controls reasoning? Same effect on every model?**

The field is `thinking`, and the effect is not uniform. What a given value of `thinking` does depends on the Claude model that receives it. Many models support thinking, among them `claude-opus-5-6`, `claude-sonnet-5-5`, `claude-haiku-5-5` and `claude-opus-4-5-20251101`, so look up how the model you call treats a value instead of assuming that one setting means the same thing everywhere.

Two other controls affect thinking too. At a lower effort level, Claude thinks less often and for less time, though hard tasks can lose quality. `max_tokens` is a hard limit on thinking and text together, and a limit that's too low cuts off the answer.